**Code review: caching a policy and a warranty in a Claude API request**

This change adds prompt caching to a Python support app that sends two document blocks in the user message.

```python
content = [
    {"type": "document",
     "source": {"type": "text", "media_type": "text/plain",
                "data": POLICY}},
    {"type": "document",
     "source": {"type": "text", "media_type": "text/plain",
                "data": WARRANTY},
     "cache_control": {"type": "ephemeral"}},  # cache up to here
    {"type": "text", "text": "Can I return opened headphones?"},
]
messages = [{"role": "user", "content": content}]
```

**Marker placement: approved.** You asked whether `POLICY` needs a marker too. It does not. The `cache_control` marker sets a stopping point, and the API caches everything from the beginning of the request up to and including the marked block. That cached text is the prefix, and with the marker on `WARRANTY` it contains both documents. The question correctly follows the last document.

**System prompt marker: not needed.** A request's parts always arrive as tools, then system prompt, then messages. Our system prompt precedes the marked warranty, so it is already inside the prefix.

**Personalization: please change before merging.** Your description proposes adding the customer's name and recent orders to the start of the system prompt. Since the system prompt is part of the prefix, each customer would then get a different prefix. The API reads the cache only when the prefix is exactly the same as before, and it writes a new one whenever any text in it changes, so the cached policy and warranty could not be reused from one customer to the next. Put the name and orders after the marker, beside the question.